**Decision guide: can this Claude Code session handle PHI?**

This guide applies to a Claude Enterprise organization with the HIPAA configuration applied. That configuration is an organization setting that places Claude Code (local mode) and Cowork (local mode) under the organization's Business Associate Agreement (BAA) with Anthropic. Protected health information (PHI) belongs only in sessions the BAA covers.

**1. Does traffic pass through an LLM gateway or a custom base URL?** Members can run Claude Code this way. The session runs without the HIPAA configuration, however, and the BAA doesn't cover it. Keep PHI out.

**2. Does the session use a Claude Console API key?** These sessions are also available, and they also run without the HIPAA configuration. Coverage depends on the Claude Console organization behind the key:

- With zero data retention (ZDR) enabled, the session is covered, and that coverage comes through ZDR rather than through the HIPAA configuration.
- Without ZDR, the session is not covered.

**3. Do you want a Covered Model?** Covered Models, such as Claude Fable 5, are the models that need 30-day data retention. In local Claude Code and Cowork sessions they are available and covered. The exception is an organization that has ZDR for Claude Code: there, Claude Code can't use Covered Models unless Anthropic has expressly authorized it for that organization.

**4. Is fast mode in use?** Fast mode in Claude Code is in research preview, and the BAA doesn't cover it, so PHI stays out of it. It is off until an Owner turns it on in Organization settings > Claude Code. Applying the HIPAA configuration leaves that setting as it was.

A member who signs in to Claude Code in the terminal with a Claude Enterprise account, connecting directly to Anthropic rather than through a cloud provider or gateway, is running Claude Code (local mode), which is covered.